`output_tokens`, a field of the `usage` object that the Claude API returns, gives the number of output tokens billed for a response. With thinking, Claude's reasoning before its answer, the field covers the full thinking as well as the reply. For that reason the figure does not line up with the text a developer can read. In this response, 505 output tokens are billed:

```json
{
  "usage": {
    "input_tokens": 64,
    "output_tokens": 505,
    "output_tokens_details": {
      "thinking_tokens": 163
    }
  }
}
```